Thirty attempts is what a wedding-planning app's developer would like to give an agent that builds a seating chart around long lists of guest preferences. She wants to know where the number of tries is set.

In Claude Managed Agents, a session started with a `user.define_outcome` event is graded against a rubric on each iteration, and the agent revises its work. The optional `max_iterations` field on that event sets how many iterations are allowed. When it is omitted, the default is 3. The highest accepted value is 20, so 30 is out of range. Using the Python SDK, she starts with 5:

```python
client.beta.sessions.events.send(
    session_id=session.id,
    events=[{
        "type": "user.define_outcome",
        "description": "Write the seating chart as seating.md",
        "rubric": {"type": "text", "content": "- Every guest has exactly one seat"},
        "max_iterations": 5,
    }],
)
```